**Freeing disk space after moving Claude's files**

Rafael, a video editor, is running out of room on his laptop's internal drive. He changes the storage folder in Claude Desktop's Settings to a larger drive and plans to trash the old folder right away.

He should look at his Cowork projects first. Changing the storage folder makes Claude Desktop copy his files to the folder he chose, so the old folder keeps its files. Any Cowork project that has a folder in the old location goes on using it. Rafael goes through his projects to see which ones have a folder there, and he leaves the old folder in place for as long as he needs those projects.